**Cost-plausibility screen: how the projection is computed**

The cost-plausibility screen in a Claude model × effort cost search projects what each candidate model tier's low-effort cell would cost. It works at matched effort, multiplying the tier's token prices by a low-effort billing texture, which is the workload's token profile. The round-0 diagnostic has already measured that texture on the old model. If the only texture available comes from the baseline's own effort level, discount it by the effort ratio measured in round 0 before applying the screen's bar.